**The `Trust <directory>?` question in `claude remote-control`**

`Trust <directory>?` is the question that `claude remote-control` (alias `claude rc`) asks when Claude Code's Remote Control server mode starts in an untrusted directory; before v2.1.284 the command never asked it. Answering `n` declines, and so does pressing Enter. In either case the command prints a `Remote Control did not start` message that names the directory and exits with code 1. Run `claude rc` again to get another chance to answer `y`.